For a thesis on parliamentary speeches, a linguistics graduate student wants to try Claude and needs a key of her own. Searching the Claude API reference, she lands on an endpoint for fetching a key and wonders whether she has to write code just to get one.

She does not. To view or create her own API keys, she goes to the API keys page in the Claude Console.

The endpoint she found is Retrieve API Key, `GET /v1/organizations/api_keys/{api_key_id}`, and it serves another purpose. It belongs to the Admin API, requires an Admin API key, and is intended for programmatic key management: looking up information about one key in an organization by its ID. It also never returns a key's secret value. Someone writing a management script would use that endpoint, while a person who wants to see or make their own keys uses the Claude Console.